**Converting a one-call Claude script into something that keeps going**

You have a Python script that sends a request to the Claude Messages API, runs one tool, returns the result and prints the answer. Two edits let it handle longer tasks. Move the conversation into a list defined once, `messages`, and add each new turn with `messages.append(...)` instead of writing the array out again. Then wrap the step that runs the tool and returns its result in a `while` statement that repeats until `stop_reason` is something other than `"tool_use"`. The resulting structure is called an agentic loop.